**Q: Our team basically lives in Slack. Is there an official way to get Claude in there, or do we have to keep switching to another window?**

Yes, the product for that is Claude Tag. Claude Tag is a Slack integration that brings Claude into your team's Slack channels, so you can work with Claude inside the conversations your team is already having. Once it's in place, people in a channel tag `@Claude` into a thread and give it something to do. Check your plan first, because Claude Tag is offered on Team and Enterprise plans. Its setup and usage documentation is on claude.com.